Three values of Voyage AI's `output_dtype` parameter, which sets the data type of returned embeddings on supported models, compare as follows:

| Value | Each element | Notes |
| --- | --- | --- |
| `float` | 32-bit (4-byte) single-precision floating-point number | Default; highest precision and retrieval accuracy |
| `int8` | 8-bit (1-byte) integer | Range -128 to 127 |
| `uint8` | 8-bit (1-byte) integer | Range 0 to 255 |

A request that does not specify `output_dtype` receives `float` embeddings. The two integer types are quantized forms, meaning lower-precision versions of the values.